**Q: I follow my Claude Code sessions from my phone with Remote Control while I'm away from my desk. I always assumed I had to wait for a whole reply to finish before any of it shows up. Still true?**

No, that changed in Claude Code 2.1.326 on November 16, 2026. That release improved Remote Control, the feature that connects a session to your phone or browser, so that replies stream to the device as they are being written. The improvement covered three kinds of session: those started with `claude remote-control`, sessions in Claude Desktop, and sessions in VS Code. You can start reading an answer on your phone or in the browser while Claude is still producing the rest of it.